The check "Calibrated against human labels" in the audit checklist of Anthropic's eval-audit-and-sweep skill (cwc-workshops GitHub repository) applies when an eval's grader is an LLM judge. Claude is to find out whether the judge was validated on a sample that humans labelled independently, and what the agreement rate was. A few dozen examples are usually enough, according to the checklist. When agreement on clear-cut cases falls well below about 90%, the judge prompt usually needs another iteration before its scores can be trusted for comparing models.